# Three ways a Zoom Video SDK Flutter app can get its state wrong

An app's interface and the SDK beneath it can disagree. The Flutter troubleshooting guide in the Video SDK skill of Zoom's partner-built Claude plugin describes three symptoms of this general kind and gives each a different remedy.

| Symptom | What the guide says to do |
|---|---|
| The UI shows contradictory status during initialization, for example success text treated as failure | Normalize success checks against both the SDK constants and the returned success strings |
| Event callbacks are not handled consistently | Register the event listener before critical actions, avoid scattered listeners in multiple widgets, and centralize callback dispatch into one state path |
| Media controls appear inconsistent | Check permission states, re-check helper availability after a session reconnect, and use event-driven status updates |

The first remedy concerns how a result is interpreted. The success check has to account for two forms, the SDK's constants and the success strings that are returned.

The second concerns structure. An event callback is code that runs when the SDK reports an event, and the guide wants those callbacks to pass through a single state path rather than through many widgets.

The third concerns where displayed status comes from. The guide contrasts event-driven updates with "optimistic UI assumptions", where an interface presumes that an action worked, and it advises against the latter.

Permissions appear in the guide at two moments. Runtime permissions for camera, microphone and, on newer Android versions, Bluetooth connect should be requested before init or join. Later, when media controls look inconsistent, the permission states to check are camera, mic, and storage where needed.